**Error handler of the axios response interceptor (Zoom plugin testing guide)**

The error handler in the axios response interceptor of the Zoom plugin's testing guide is the second function passed to `axios.interceptors.response.use`. It logs `error.response?.status` and `error.config?.url` on one line, logs the error body `error.response?.data` on the next, and then rethrows the error. The Zoom plugin is a partner-built Claude plugin in Anthropic's knowledge-work-plugins GitHub repository.

```javascript
axios.interceptors.response.use(
  response => {
    console.log(`<- ${response.status} ${response.config.url}`);
    return response;
  },
  error => {
    console.error(`<- ${error.response?.status} ${error.config?.url}`);
    console.error('Error:', error.response?.data);
    throw error;
  }
);
```